Debugging sessions at a game studio involve huge crash logs, and the triage tool needs a Claude model that can both reason through a problem and hold at least 200,000 tokens of input. A hand-kept allowlist of models has been doing this job.

One Python SDK expression over the Claude Models API replaces the allowlist with live data:

```python
[m for m in client.models.list()
 if m.capabilities and m.capabilities.thinking.types.adaptive.supported
 and (m.max_input_tokens or 0) >= 200_000]
```

It selects models that have adaptive thinking and a context window of 200,000 tokens or more. The loop iterates the result of `client.models.list()` directly, which auto-paginates, and does not use `.data`. Testing `m.capabilities` first skips models where that field is `None`. `max_input_tokens` is the context window, and `or 0` turns an empty value into zero so the comparison still works.